**Multiagent session on Claude Managed Agents: a subagent got bad instructions. How do I find which thread sent them?**

Look at the cross-thread message events. An `agent.thread_message_received` event carries `from_session_thread_id`, which identifies the thread that the message came from. That is the field that answers your question.

To follow the same traffic from the sender's side, read the `agent.thread_message_sent` events, where `to_session_thread_id` identifies the destination thread. Each direction has its own field name, so branch on the event type before reading: sent events point forward to the recipient, and received events point back to the sender. Both event types belong to multiagent sessions.